**Q: What is Claude Haiku 5.5 actually meant for? I'm choosing a Claude model for a step that sorts thousands of support tickets into queues.**

Ticket sorting is the kind of job Claude Haiku 5.5 was designed around. Anthropic built it for workloads where request volume is high and latency matters. The typical examples are classification (assigning a label), routing (deciding where a request goes next), extraction (pulling fields out of text), and subagent tasks, where it handles a piece of work inside a larger agent system. Labeling each ticket and sending it to a queue combines classification and routing, so Claude Haiku 5.5 on the Claude API matches your use case.